A 96% cut in mean time to resolution, meaning the average time needed to resolve an incident, is the headline figure of Anthropic's case study on one cybersecurity startup. Investigations that ran for several hours give way to structured, evidence-cited attack reports and response options delivered in under five minutes. The company behind the result is Artemis, which builds an AI-native protection platform for enterprise security teams on Claude.